**I've never used Claude. Do I need to learn some special prompt syntax before I start?**

No. Claude, the AI assistant made by Anthropic, takes requests in plain language. It can read your documents, draft and edit text, work across your tools and reason through hard problems with you, and you describe what you want in ordinary sentences. Attach documents when they would give Claude more to go on. If you suspect your request is unclear, ask Claude to put questions to you before it begins the work. Your first prompt doesn't have to be perfect either: when an answer misses the mark, tell Claude so, and it will adjust.